`configure` is a component of the Instagram plugin for Claude. It explains how to connect an Instagram account to Claude through the plugin's connector, checks whether the account is connected, and covers disconnecting. Its description says to use it when the user asks to set up, connect or configure the connection.